**Q: If I switch our Entra ID connector in Claude Desktop to the OS broker, I can delete the redirect URI from the app registration, correct?**

No, keep the redirect URI registered (by default `http://127.0.0.1:53280/callback`). A device that doesn't have the OS identity broker falls back to signing in through the browser, and that path needs it.

To use the broker for Microsoft Entra ID, set `oauth.authFlow` to `broker` on the managed MCP server's `managedMcpServers` entry in your MDM or bootstrap configuration. Fill in `tenantId`, `clientId`, and `scope` under `oauth` as well.

Check your tenant type first. The broker setting works only with commercial tenants and Microsoft 365 GCC tenants, so it doesn't apply to a GCC High or DoD tenant.